**Q: I'm hoping to ask Claude about housing and inflation using real government figures. The USAFacts connector handles subjects like those, doesn't it?**

Yes, both are among the topics that its Claude marketplace listing names. The USAFacts Government Data Connector covers topics like unemployment, housing, inflation, federal spending and the national debt. These five are offered as examples. To ask about one of them, begin your prompt to Claude with "use usafacts" and then pose the question. USAFacts says it is starting with economic data and adding more government datasets over time, and you can see what data is currently available at https://usafacts.org/claude-connector/.